Preparing for customer calls in a consistent way takes two ingredients: facts about the customers and a routine for turning those facts into preparation. In the Claude apps, the facts can be customer profiles uploaded to the knowledge base of a project, Claude's feature for storing reference materials. The routine can be a "customer call prep" Skill, meaning a packaged procedure that Claude executes. The arrangement works because Skills can draw on knowledge kept in a project.